The Claude Code Analytics API, also called the Claude Code Analytics Admin API, returns daily aggregated usage and productivity metrics for the Claude Code users in an organization. Organizations call it from their own code to study developer productivity and to feed custom dashboards. It is served from `https://api.anthropic.com` at this path:

```text
/v1/organizations/usage_report/claude_code
```